Chloe is a freelance web designer who asks Claude to draft landing pages for her clients. The pages work, but she finds that a bakery site and a law office site come out looking alike, and she spends her evenings restyling them by hand.

The Claude Cookbook treats this as a prompting matter. Its recipe "Prompting for frontend aesthetics", dated October 2025, is a guide to prompting Claude for distinctive, polished frontend designs that avoid generic aesthetics. Frontend here means the part of a site or app that visitors see. Chloe can read the guide at platform.claude.com/cookbook, where it is listed under Responses and Skills, and revise the way she asks for designs before she starts on the next client's page.